A freelance translator named Élodie keeps Claude open in one browser tab among dozens. She loses it constantly, and the documents she works on sit in folders on her own computer. She asks what would change if she installed something instead of using the website.

The Claude desktop app differs in three ways. It is always accessible from the dock, so she does not have to search through tabs. It includes quick entry, which gives instant access to Claude from anywhere in the system. It also offers desktop extensions, which connect Claude with local tools and files.

For Élodie, the dock and quick entry address the lost tab, and desktop extensions address her local documents. The app is available on every plan type, though some features are only for paid plans.